**Writing space for younger and older students: a comparison**

The k12-lesson-plan-creation skill in Anthropic's anthropics/k12-teacher-skills repository tells Claude how much room to leave for handwriting on printed Design pages, the US-Letter pages of a lesson's Design canvas. Several of its measures change with the students' age.

| Element | Younger students | Older students or general rule |
|---|---|---|
| Answer space | Close to three inches for a 2nd grader | At least an inch and a half for a 10th grader |
| Blank within a sentence | Longer than the general rule | About 2 inches for one word, the rest of the line for a phrase |
| Row a student writes in | Up to two inches for the youngest | About an inch and a half |
| Handwriting lines under full-sentence answers | Default in K–5 | From grade 6 up, only on request |

"On request" means that the teacher asks for lines, or that `lesson.json`, the file holding the lesson's content, marks the answer box `ruled: true`.

Other rules hold at every grade. Answer spaces stay plain white under their prompts, with no fill, no rounded corners and no border, even a faint one. A blank is real writing space rather than a placeholder, so it is as long as the words that go there. Every row someone writes in needs a set height, since a row that sizes itself around empty cells collapses to almost nothing. On the observation grid, rows are 1+ inches, and the grid begins its own page, which its rows share.

Handwriting lines appear only under full-sentence answers and are all the same distance apart. Math work is done in open space, although a math task answered with a written response follows the regular rules for lines.